**Usage limits on Claude Pro, Max, and Ultra**

Claude's Pro, Max, and Ultra plans for individuals differ in which usage limits apply. Pro and Max each have a five-hour session limit and a weekly limit. Ultra has a weekly limit, and verified Ultra accounts don't have a five-hour session limit. In addition to the general weekly limit, Max and Ultra carry a separate weekly limit for Fable.